Teachers using a lesson-plan generator report that it looks frozen. The developer confirms that streaming is enabled, yet the log shows silence followed by the whole lesson text. As a workaround, the app fakes a typing animation afterwards.

The silence comes from standard buffered streaming on the Claude API. When a tool lacks `eager_input_streaming`, the API buffers and validates each parameter value, so a large parameter yields nothing until Claude has finished generating it. Setting `eager_input_streaming` to `true` on the lesson tool enables fine-grained tool streaming. Fragments then arrive from the moment Claude begins the parameter, and they are typically longer, with fewer breaks in the middle of words.

The cost is that the input is unvalidated and may be partial or invalid JSON. A strict tool's input can also still arrive in larger parts or all at once at the end.